A developer building a travel itinerary planner on the Claude API notices that a ten-city trip takes far longer than a one-city trip and uses many more tokens. The app gives Claude one tool for looking up hotels, and Claude calls it city by city.

The cause is the way standard tool use works. Every tool call is a round trip: Claude calls the tool, the result enters Claude's context, Claude reasons about it, and then Claude calls the next tool. A chain of calls adds up both latency and tokens, although most of the intermediate data is never needed again. Here, full hotel lists pile up in context when only the chosen hotels matter.

Programmatic tool calling addresses this pattern. Claude composes the calls into a script that runs in the code execution container, and only the script's final output returns to Claude.